Line, bar, area, pie, donut, scatter, bubble and financial charts are common chart types handled by DevExpress Blazor Charts, whose components include `DxChart`, `DxPieChart` and `DxPolarChart`. Generating and configuring them, along with their data binding, axes, series and labels, is the job of one skill in the Claude marketplace plugin DevExpress Blazor Components. That skill is `devexpress-blazor-charts`.